The Zoom Cobrowse token endpoint shown in the zoom-cobrowse-sdk skill accepts a POST whose JSON body has three fields: `role` (1 for customer, 2 for agent), `userId` and `userName`. Its response is a JSON object with a `token` field holding the JWT used by the Zoom Cobrowse SDK.

```javascript
// POST https://YOUR_TOKEN_SERVICE_BASE_URL
{
  "role": 1,           // 1 = customer, 2 = agent
  "userId": "user123",
  "userName": "John Doe"
}

// Response
{
  "token": "eyJhbGciOiJIUzI1NiIs..."
}
```